**New laptop. Will my Claude chats and skills from Excel show up once I sign in?**

Mostly no. Claude for M365 keeps chat history, uploaded skills, and connector registrations on the device. They are not synced between devices and no server holds a backup. The one exception is a skill you saved with **Save to claude.ai**, which the add-in stores in your Claude account rather than in the local `claude-local-skills` store. That option appears only when the add-in connects to claude.ai with a Claude account. Local storage doesn't mean the content never travels: the add-in still sends the contents of chat history and skills to the model endpoint when Claude uses them.